Before advising an owner to raise or cut a marketing budget, Claude is supposed to compare cost per lead with spend. Where a channel is saturating, meaning leads get pricier as spend grows, the model answer keeps the budget level and improves the ad creative first, noting that another 50% of budget would likely buy leads at USD 90. This rule and its example come from the gotchas file of the growth-pulse skill in Anthropic's small-business plugin.